Halfway through a long thread about quarterly forecasts, analyst Tomás asked his admin to give Claude access to the company's Google Cloud data. The admin did so within minutes, but when Tomás returns to the same thread and repeats his question, Claude shows no sign of knowing about the new access.

This is expected in Claude Tag. A thread that is already running isn't told about a federated connection (one made through **Federated agent access**) added after the thread started. The reliable way to test a new connection is to open a new thread. If Tomás wants to stay in the existing one, he has two options. He can ask Claude for the service by name, or he can send this message in that thread:

```
@Claude !restart
```